**Entering plan or read-only mode without losing reasoning**

An agent that switches to read-only mode needs fewer tools and new instructions. Rewriting the system prompt or substituting a different tool list looks like the direct route, but on Claude Fable 5.1, Sonnet 5.5+ and other preserved thinking models it breaks the Claude API's match between replayed thinking blocks and the conversation that produced them. The safe approach only adds to the conversation. Send the plan or read-only instructions in a newly appended message, withdraw the unavailable tools with `tool_removal`, and offer them again later with `tool_addition`.